Claude Opus 4.7 introduced the tokenizer that Claude currently uses, and it marks a change in how much text a token count represents. With the current tokenizer, 1M tokens comes to roughly 555k words, or about 2.5M Unicode characters. Claude models that came before it fit about 750k words into the same 1M tokens. All of these figures are approximate.